# Self-test: running many self-hosted Claude Managed Agents deployments in one Kubernetes cluster

**1. A team creates environments named `trusted` and `untrusted` in one deployment. Are the two trust levels separated?**
No. Environments within a deployment don't keep trust levels apart. A self-hosted Claude Managed Agents deployment serves one tenant at one trust level, so this team needs two deployments.

**2. A second deployment has new workers and a new server API key, but points at the first one's database. Is it complete?**
It is not. A deployment for a tenant or a trust level has its own database, its own server API key, and its own workers, the programs that run the agent's shell and file tools. If both use a secret manager, their secrets must be kept apart there too.

**3. Two deployments use single sign-on and were copied from one template, including `audiences`. What should change?**
Each should list `audiences` entries that no other deployment lists, which makes it refuse tokens meant for the others.

**4. All deployments call the model through one model gateway. How are they told apart?**
Each gets its own value for a header such as `x-tenant-id`, set under `inference.headers`.

**5. Metrics were turned on through the server Helm chart. Who can reach them?**
Anything with a route to a server pod's address can, unless a NetworkPolicy blocks the traffic. The endpoint listens on port 9464 of every server pod and asks for no credential.

**6. How does that differ from setting this variable with no address?**

```
OTEL_METRICS_EXPORTER=prometheus
```

The endpoint then listens on its default, `localhost:9464`, which only the same machine can reach.